Anthropic's healthcare and life sciences skills are Agent Skills meant to make Claude more useful for researchers, clinicians and healthcare developers. Bioinformatics bundles cover scVI-tools and Nextflow deployments for genomic pipelines and single-cell RNA sequencing. Clinical trial protocol generation accelerates protocol development. Scientific problem selection helps researchers identify and frame impactful research questions. FHIR development helps developers write more accurate code for health data interoperability. Prior authorization review cross-references coverage requirements, clinical guidelines and patient records.